Watching a preview being assembled, a wealth adviser notices that peer prices and earnings have arrived but no valuation multiples or performance figures have appeared, and wonders if a step was missed. Nothing was skipped. The `earnings-preview-single` skill in the S&P Global plugin (anthropics/financial-services repository) ends its Phase 3 competitor data collection with the instruction "Do NOT calculate P/E or returns yet."

At that point the raw data is on disk in `/tmp/earnings-preview/`, in files such as `prices.csv` and `peer-eps.csv`. The skill places the P/E and stock return calculations in Phase 6, Verification, where Claude reads from those saved files. This matches the skill's rule that the files, not memory of earlier conversation, are the single source of truth for every number in the report.